**Q: I send my first message to a Managed Agents session with the `ant` CLI, then start the event stream, and the beginning of the run is missing. Where did those events go?**

They were emitted before your stream existed. In the Anthropic CLI (`ant`), the beta command `ant beta:sessions:events stream` delivers only the events that a Claude Managed Agents session emits after the stream opens. It doesn't replay what came earlier.

Reverse your order. Open the stream first, and only then send the kickoff message with `ant beta:sessions:events send`. This ordering is known as "stream-before-send". If you send first, the session can start producing events while nothing is listening, and your stream will never show those early ones.